Approving a stored login for one of Claude's browser tasks does not give Claude an ongoing pass to the 1Password vault. The approval covers only the current task, and the access stops when the task finishes. This per-task scoping is how 1Password for Claude handles credentials; the integration is a beta for paid plans and runs with Claude Desktop on macOS and Claude in Chrome.